Occasionally a developer who sent a schema to the Claude API may receive a response that does not conform to it. Such mismatches are rare. For models later than Claude 5.5, the place to look is the response's stop reason, which states why generation ended and can tell the developer when a mismatch occurred. This behavior belongs to structured outputs, the Claude Platform feature for making responses follow a schema.